A developer looking for an in-meeting Zoom App's client ID and client secret finds them in the app's credentials on the Zoom Marketplace. The in-meeting apps guide of the partner-built Zoom plugin, in the anthropics/knowledge-work-plugins repository, points to those Marketplace App Credentials for two environment variables. The ID goes into `ZOOM_APP_CLIENT_ID` and the secret goes into `ZOOM_APP_CLIENT_SECRET`.